A multi-asset portfolio manager wants to see how bonds, currencies and equities moved around a major event, laid out in one view she can explore. Across the hall, a colleague who oversees private holdings wants the key numbers from all his companies gathered together.

Both requests match the on-demand dashboard use case in Anthropic's guide "The AI Investment Firm." There, portfolio managers ask Claude for interactive dashboards built on the firm's connected data. The guide gives two examples: cross-asset moves around an event, and a roll-up of portfolio-company metrics, which combines figures from several holdings in one place. Each manager would describe the view wanted and ask Claude to build it from the data the firm has connected.